**Q: A collaborator sent me a reference model they trained a while back, and I'm hitting a version mismatch when I try to map my own cells onto it. I installed scvi-tools separately from them. Which install should I be running?**

Run the same scvi-tools version that was used to train the reference model. Anthropic's bio-research plugin covers this in its scvi-tools skill, in the guide to scArches, the method for mapping new query data onto a pre-trained reference. The guide traces a version mismatch to using a different scvi-tools version, and matching the version from reference training is its fix. Ask your collaborator which version they trained with, then compare it with yours:

```python
import scvi

print(f"scvi-tools version: {scvi.__version__}")
```